Judges at a student robotics competition approved one revision of the scoring instructions, and mentors keep drafting newer ones. The developer wants the feedback agent tied to the approved revision. His workaround so far is banning uploads.

In Claude Managed Agents, the instructions are a custom skill, and the skill reference in `agents.create()` has a `version` field. It accepts `"latest"` or a specific version number, and omitting it defaults to `"latest"`. To pin the agent, he sets the number. In the Skills API, `GET /v1/skills/{id}/versions` lists the skill's versions, and `GET /v1/skills/{id}/versions/{version}` fetches one. In the TypeScript SDK, with `approvedVersion` holding the chosen version number:

```ts
const agent = await client.beta.agents.create(
  {
    name: "Scoring Agent",
    model: "claude-opus-5-6",
    system: "You give feedback on robotics entries.",
    skills: [
      { type: "custom", skill_id: "skill_abc123", version: approvedVersion },
    ],
  }
);
```